`Not run · auto mode's check had no usable answer` is a dim row in a Claude Code conversation. It means that Claude Code blocked a tool call without a verdict from auto mode's classifier. Text that reports a problem with the classifier itself, such as `Auto mode could not evaluate this action`, means the same. An action stopped this way has no row on the **Recently blocked** tab of `/permissions`, so it can't be approved there. For a `Not run` row, press `Ctrl+O` to read the full message.